Keeping Claude admin work in a dedicated shell does not fully isolate it. The `ant` CLI's active profile is shared among shells, and `ant auth login --profile admin --admin` sets it to `admin`. A client elsewhere that follows the active profile, `ant` itself for example, may then act with admin rights until the profile is switched back. Cleanup after the work should reverse the sign-in's changes and restore the earlier profile. To know which one that was, look for the asterisk beforehand in the output of `ant profile list`.